**Why the rejection message never changes**

Hoping to show operators a helpful alert, the developer of a greenhouse-monitoring tool writes code that reads the login error text and sorts it into "expired token", "wrong issuer" and "wrong subject". In testing, every case prints identical words.

That parser cannot work. In Workload Identity Federation, the tool sends an assertion (the JWT from its identity provider) to `POST /v1/oauth/token`. Whichever check the assertion fails, Anthropic answers with one opaque response: status `401`, type `authentication_error`, message `Authentication failed`. The uniformity is deliberate, since errors that differed by cause would let a caller probe how a federation rule is configured.

The alert should treat this 401 as a single condition and send operators to the authentication history in the Claude Console, where the deny reason is recorded on the attempt's entry.